**User actors and system actors side by side**

Who performed a Security posture activity in the Compliance API is described by its `actor` object. When you convert the activity to OCSF 1.6.0, version 1.6.0 of the Open Cybersecurity Schema Framework for security events, the value of `actor.type` decides which attributes get filled.

| OCSF attribute | `user_actor` | `system_actor` |
| --- | --- | --- |
| `actor.user.uid` | from `actor.user_id` | not set |
| `actor.user.email_addr` | from `actor.email_address` | not set |
| `src_endpoint.ip` | from `actor.ip_address` | not set |
| `http_request.user_agent` | from `actor.user_agent` | not set |
| `actor.app_name` | not set | from `actor.service` |
| `unmapped.actor.type` | `user_actor` | `system_actor` |
| `metadata.profiles` | includes `host` | includes `host` |

Two of a user's four fields leave the OCSF `actor` object altogether: the IP address goes to `src_endpoint` and the user agent to `http_request`.

The bottom rows apply to both kinds. An OCSF profile is an optional set of attributes, and `host` is the profile that carries `actor`, which is why it is listed. The actor type is copied as it stands, producing for example `"unmapped": { "actor": { "type": "user_actor" } }`. Queries can read that value directly instead of inferring the kind of actor from which attributes exist.

The system column is the one exposed to a schema change. OCSF 1.9.0 deprecates `actor.app_name` and prefers `actor.application`. A separate difference in OCSF 1.7.0 concerns identifiers and matters for either actor: there, `metadata.uid` identifies the OCSF event itself, while the identifier from the originating system sits in `metadata.original_event_uid`.